PDF and Word files are accepted but cannot be searched, so papers, protocols, analysis plans and regulatory reviews should be provided as text, Markdown or HTML. Alongside those documents, the user gathers ClinicalTrials.gov records as API v2 JSON: the target trial's own record, which is mandatory, plus records for similar trials and for other drugs in the same class. These user-supplied files are the inputs to Clinical Trial Forecast, the skill in Anthropic's `anthropics/life-sciences` repository that estimates a trial's probability of success.